A front-end programmer is filling a dropdown in a Windows conferencing app so that presenters can pick the language they are about to speak. She needs the choices to come from the SDK and not from a hand-typed list.

In the Zoom Video SDK for Windows, the live transcription helper has a method, `getAvailableSpokenLanguages()`, that returns an `IVideoSDKVector<ILiveTranscriptionLanguage*>*`, a pointer to the SDK's own list type. The transcription example in the partner-built Zoom plugin, in Anthropic's knowledge-work-plugins repository, walks that list with `GetCount()` and `GetItem(i)` and copies the entries into a `std::vector` named `languages`:

```cpp
IVideoSDKVector<ILiveTranscriptionLanguage*>* langList =
    m_helper->getAvailableSpokenLanguages();

if (langList) {
    for (int i = 0; i < langList->GetCount(); i++) {
        languages.push_back(langList->GetItem(i));
    }
}
```

Here `m_helper` is the helper obtained from `getLiveTranscriptionHelper()`.